A head start for defenders was what Anthropic said it gained by giving its most capable frontier model to only a small group of organizations, those securing the world's most critical software. They could locate and repair vulnerabilities ahead of the point when comparable models went on general release or got to malicious actors. The models involved were Claude Mythos Preview and its successor, Claude Mythos 5. Writing on August 21, 2026, Anthropic dated the launch of this effort to April; its name is Project Glasswing.